Before any message is drafted, four kinds of Common Room data are collected on the target: product activity and engagement, community activity, third-party intent signals such as job postings, news and funding, and relationship history covering prior contact, meetings and email opens. If the user supplies a company but no person, title, engagement and role decide which contact Claude chooses. Opted-out contacts are excluded, which rules out researching them, drafting for them or enrolling them. These instructions make up the lookup step that opens the Common Room plugin's compose-outreach skill.